Members of an astronomy club steer a remote telescope by chatting with a Claude agent, and a "tidy up this chat" button condenses the night's conversation. Pressing it while the telescope is still slewing produces an API rejection.

The button sends an on-demand compaction request, the Claude API beta (header `compact-2026-09-04`) that returns a summary block when called with `"compaction": {"type": "summarize"}`. During a slew, the last `assistant` turn ends in a tool call whose result has not been sent. The API rejects a compaction request in that state. The summarization call reads tool definitions but never runs a tool.

The order of operations fixes it. The app notes the button press, waits for the slew to finish, sends that turn's tool results, and only then compacts. The compaction request should carry the same system prompt and tools as the rest of the conversation.